A red alert in the frontend of the TypeScript email-agent demo (anthropics/claude-agent-sdk-demos) marks a high-priority notification from a listener, one of the demo's event-driven scripts. Blue stands for normal priority and gray for low. Each alert also displays the name of the listener, its message, and the time converted to local format:

```typescript
new Date(notification.timestamp).toLocaleTimeString()
```

The Listeners specification assigns this rendering to the `ListenerNotification` component in `client/components/ListenerNotification.tsx`.